Filtering a response after it arrives comes too late to screen a remote tool's picture, because Claude has already received it by the time application code sees it. A chart label or a line in a screenshot could hold instructions aimed at the model. When the MCP connector (beta, `mcp-client-2026-11-21`) returns images from Model Context Protocol (MCP) servers through the Messages API, limiting connections to trusted servers is the safeguard against this indirect prompt injection risk.